Lokalise, a localization platform with an AI translation engine, achieved an 82.6% AI suggestion acceptance rate with Claude 3.5 Sonnet, according to its case study on claude.com. AI suggestions are translations proposed to human translators, who can accept, modify or reject them. The case study states that this result with Claude 3.5 Sonnet outperformed other frontier models.